Separate plugins, authentication flows and standalone tools are three kinds of overhead that JetBrains developers avoid when using the company's first third-party coding agent. One chat interface, delivered via JetBrains AI Assistant, holds all AI assistance in the IDE. Anthropic's case study labels these two advantages "No deployment overhead" and "Unified experience" in its description of Claude Agent.